**Q: Would attaching Claude Fable 5.1 as an advisor lift Claude Opus 5.5 close to Fable's own chart-reading score?**

It didn't in Anthropic's Chartography runs on Claude Managed Agents. Claude Opus 5.5 at `low` effort scored 70, 68 and 68 alone. With a Claude Fable 5.1 advisor configured (a model it could consult), it scored 59, 63 and 63, and it asked for advice on only 1 of 300 tasks.

Claude Fable 5.1 alone at `high`, its default, averaged 80.0 on October 7, 2026, using the same implementation and platform settings. The Opus 5.5 runs (September 20, 2026) had server-side fallback off and a safety classifier judging every tool call. Run-to-run spreads on this benchmark reached up to 10 points.